A cellist is preparing for a week of concerts abroad, and he has a pile of small questions. Which flight suits the rehearsal times? How much luggage does his ticket allow? Is the plane on time today, and what is there to see on his free afternoon? He would rather not jump between several web pages to find out.

The Turkish Airlines MCP App, listed in the Claude marketplace as the airline's official app, covers these questions. According to its listing, users can search and compare flights, check live status, look up booking details and baggage allowance, browse city guides, and discover promotions. The listing says that all of this happens "directly inside Claude."

He selects "Add to Claude" on the listing. Flight comparison addresses his rehearsal schedule, the baggage allowance lookup his luggage, live status his departure day, and the city guides his afternoon off.